**The remote sign-in in a Claude Desktop SSH session**

The remote sign-in is the Claude Code login that Claude Desktop sets up on the remote machine of an SSH session when you use a Claude account. An SSH session runs Claude Code on that machine while you work in Desktop, and Desktop signs it in for you. This sign-in expires. Once it does, a task that you left running on the remote machine either waits or stops.